Cloning a session's repositories and pointing its tools at the server's egress gateway, if there is one, are jobs done before the worker starts by two scripts. When you build your own sandbox image for self-hosted Claude Managed Agents workers, take them from the release archive and mark each copy executable. For the gateway, copy `image-build/with-egress.sh` to `/usr/local/bin/cma-with-egress`. For cloning, copy `image-build/with-repositories.sh` to `/usr/local/bin/cma-with-repositories`.